After approving a long background write-up on a company, a senior analyst worries that turning it into the final report will reword the passages she has already checked.

The initiating-coverage skill, found in the equity-research plugin of Anthropic's financial-services repository, addresses this in Step 5 of Task 5 (Report Assembly). It tells Claude: "Use Task 1 research document almost verbatim. DO NOT rewrite." Task 1 is the skill's company research stage, and its 6-8K-word output is described as "already professional, substantive analysis."

Three kinds of work on that text are called for. Markdown is converted to DOCX formatting. Relevant charts from Task 4, the chart-making stage, are inserted inline throughout the text. Minor style adjustments keep the formatting consistent with the rest of the report. Under those instructions, her approved wording carries over nearly unchanged.